"Turn your fundraising data into actionable insights, right in your AI chat" is the tagline of a plugin meant for organizations that want to discuss their fundraising results with an AI assistant. The plugin appears among the plugin listings in the Claude marketplace, where it can be added to Claude. Its name is Fundraise Up for Organizations.